**First-boot commands for a Claude Code runner VM**

The first-boot step of a Claude Code self-hosted runner VM runs as root and connects the runner to the self-hosted Agent Proxy (public beta). In the example for Debian or Ubuntu on x86-64, it adds the proxy's hosts entry, pipes the starting secret from your secret manager into its file, and starts the unit:

```bash
echo '<proxy-ip> <proxy-host>' >> /etc/hosts
<secret-command> | install -D -m 600 -o claude -g claude /dev/stdin /etc/claude/environment-secret
systemctl start claude-runner
```

Start the unit only once, because a second start fails.